# Design Note: Turning a One-Off Recon into a Recurring Close Process in Claude Cowork

**Problem.** Intercompany reconciliation is due the same day every close, and several entity controllers perform it. A single good run in Claude Cowork should become the standard run.

**Keep the context.** A Cowork project created from the intercompany folder holds the FX policy, materiality threshold, and journal entry (JE) template so that they stay attached close after close.

**Capture the method.** A plugin skill, such as `/journal-entry` from the Finance plugin, is a starting point. It can be customized with the team's own practices and expertise, or completed work can be saved as a new skill. One request covers both routes:

```
Make what we've done in this task so far into a skill, or edit the /journal-entry skill with my feedback.
```

A few minutes of conversation are enough, and from then on the skill runs with the user's standards.

**Automate the timing.** A scheduled task is created by typing `/schedule` in the prompt or by opening Scheduled in the Cowork sidebar. The customized skill then runs against the newest exports automatically:

```
/schedule Every Monday at 9am, if new subledger exports are in FY26-Close/Intercompany, run /journal-entry against them and write the recon workbook and JE draft to that folder.
```

The "if" clause makes the run conditional on new exports being in the folder.

**Spread the standard.** After customization, `/journal-entry` carries the user's match logic, FX policy, and JE template. Sharing it with teammates means that every entity controller runs the same recon, sorts into the same buckets, and uses the same memo format.